On Monday mornings, Hannah, who leads a support team at a furniture retailer, asks the same questions: which machine does this complaint concern, where does that ticket stand, and who should take it? She wants to ask in ordinary sentences instead of clicking through menus.

The Freshservice plugin for Claude is described in its Claude marketplace listing as handling these tasks using natural language. The listing says users can fetch asset details, check ticket statuses, assign agents and automate routine IT workflows. Hannah could ask for an asset's details, check a ticket's status and assign an agent to it by typing her request in plain words. The listing presents the plugin as "an intelligent IT service management agent that helps your team resolve issues faster and keep operations running smoothly"; that description is the listing's own claim.